**Getting the tool that tests a skill for you**

Grace, a support engineer, is tired of opening two sessions and pasting the same prompts to see whether her ticket-summary skill (a `SKILL.md` instruction file for Claude Code) helps. The skill-creator plugin automates that with-skill versus without-skill comparison inside Claude Code, and she only needs to install it.

In a terminal, she first starts Claude Code:

```text
claude
```

Then she enters this at Claude Code's own prompt, not at the shell:

```text
/plugin install skill-creator@claude-plugins-official
```

The name after the `@` is the official marketplace, the catalog that the plugin comes from.

Her colleague works in the VS Code extension. There, and in the desktop app, the plugin is installed from the official marketplace by following the usual steps for installing a plugin. Once it is available, either of them can ask Claude to evaluate an existing skill.